Priya administers Claude for a company with several child organizations under one parent organization. She wants a single inventory of the pages, slide decks and dashboards that staff have made in Claude, and so far she has been asking each team lead to send her a spreadsheet.

The Claude Compliance API replaces those spreadsheets with its List Code Artifacts endpoint, `GET /v1/compliance/apps/code/artifacts`. It lists the Artifacts, such as pages, sites, Docs and Slides, that are owned by organizations under the parent organization.

```bash
curl https://api.anthropic.com/v1/compliance/apps/code/artifacts \
    -H 'anthropic-version: 2026-10-21' \
    -H "Authorization: Bearer $ANTHROPIC_COMPLIANCE_API_KEY"
```

Each page of results arrives in the response's `data` array. The order is by Artifact identifier, not by creation time, so Priya should not read the first entries as the oldest or the newest.